**Q: Claude Desktop 3P, collector URL: with `/v1/logs` on the end or without?**

Without. In Claude Desktop on third-party (3P), `otlpEndpoint` takes the base address of your collector's OTLP/HTTP receiver, meaning the receiver for the OpenTelemetry protocol over HTTP:

```json
{
  "otlpEndpoint": "https://otel-collector.example.com:4318"
}
```

The app adds the OpenTelemetry request paths on its own: `/v1/logs`, `/v1/metrics`, and, when traces are enabled, `/v1/traces`. Leave all three suffixes out of the value.

A path prefix is a different matter and is allowed. If your receiver lives at `https://observability.example.com/otlp`, enter that address. The app keeps the `/otlp` prefix and appends the request paths after it.